**My helper stamps `status: "running"` on every result. Is that harmless for the last one?**

*One function builds all my `tool_result` blocks for async tools on the Messages API, and I'd rather not branch.*

Add the branch, because that field decides whether the call ends. Any `tool_result` block carrying `status: "running"` leaves its call open, so an outcome sent through your helper would count as a progress update. Every other block is a final result and closes the call. No marker has to be added. Send the outcome as a plain block:

```json
{ "type": "tool_result", "tool_use_id": "toolu_01", "content": "227 passed, 1 failed: test_login" }
```

The Claude API reads a call's state only from the conversation. Async tools require Claude Opus 4.8 or a newer model, and older models return a 400 error for running or late results.